Confidence filtering is the step of discarding code-review findings that the reviewer is unsure about. In a harness built on Claude Opus 4.8, moving it out of the bug-finding step often helps. If the harness already includes a separate stage for verification, deduplication, or ranking, the prompt at the finding stage should tell the model explicitly that its job there is coverage rather than filtering.